**Worked example: turning Claude on across a newly connected Slack workspace**

An organization owner at a Claude Enterprise organization has just connected a Slack workspace to Claude Tag, which controls Claude's behavior in Slack. The platform team wants Claude on by default and uses Anthropic's Terraform provider, whose Claude Tag resources depend on the beta Claude Tag API.

The team begins in claude.ai by checking the Claude Tag spend limit. Until somebody saves a limit there, Claude Tag has no monthly cap of its own, so this check comes before Claude is enabled.

Next comes the ID. The team knows Slack's ID for the workspace, `T01ABCD2EFG`, but the workspace resource is identified by an ID that starts with `slws_`. A data source translates one into the other:

```hcl
data "anthropic_beta_claude_tag_slack_workspace" "main" {
  find_one_by = {
    slack_workspace_id = "T01ABCD2EFG"
  }
}

resource "anthropic_beta_claude_tag_slack_workspace" "main" {
  id = data.anthropic_beta_claude_tag_slack_workspace.main.id

  settings = {
    enabled = true
  }
}
```

This resource manages a workspace that is already set up, which is the case here. With `enabled = true`, Claude becomes active in each channel that hasn't set a value for itself.

Before applying, the team considers what the workspace already stores. The first apply wipes any stored setting missing from `settings`, nothing wiped can be brought back, and the wipe can flip Claude on or off. The team therefore adds every setting that it wants to keep, knowing that importing the workspace is the alternative.

If the team later destroys this resource, the workspace and its settings stay in place.